**Q: I'm new to Zoom development and my Linux integration is misbehaving. I figured Video SDK and Meeting SDK were interchangeable, so I can skip worrying about which one I'm on, can't I?**

No, and that distinction is the very first check in the Video SDK Linux preflight runbook, which ships with the partner-built Zoom plugin in Anthropic's knowledge-work-plugins repository. Step 1, "Confirm Integration Surface," asks you to confirm that the integration is a Video SDK custom session flow for Linux and not Meeting SDK.

You then verify that the UI and state are driven by session events rather than meeting semantics. One more condition applies to wrapper platforms: they require JS/native bridge synchronization checks, meaning you confirm that the JavaScript side and the native side stay in sync.